**Style guide: wording the `content` of async tool results (Claude API)**

With async tools on the Claude API, one tool call can receive several `tool_result` blocks over time, all with the same `tool_use_id`. Their wording affects whether Claude reports an outcome or calls `wait`, the tool that it uses to wait for more results.

*While the work runs.* A progress update, a later result with `"status": "running"`, says in words that the job is unfinished. It repeats the job ID and nothing else. If an earlier update covered files 1 to 40, the next one reads `Job 7: still running, files 41 to 90 converted so far.`

*When nothing is left to report.* Sometimes the last update already held all the output. Close the call anyway with one short line, such as `Job 7 has finished.` A `completed` result without `content` passes API validation, but Claude might call `wait` for output that doesn't exist.

*When the outcome replaces the first running result.* If Claude's response to the call's first running result was left out of `messages`, for example because it was empty, the final result takes that block's place. Write only the job ID and the outcome. The API would accept both texts in one block, yet a leftover "still running" can send Claude to `wait` with the outcome unreported.

*When the work is cut short.* A `failed` result opens with whatever identifies the work, continues with output that Claude hasn't seen, and closes with a fixed text:

```text
Job 7: files 91 to 104 converted. This tool call was stopped before it finished. Its outcome is unknown.
```